**Q: Am I right that once I've installed Anthropic's healthcare plugin there's nothing separate to build or download for the FHIR server?**

Yes. mcp-server-fhir ships inside the `healthcare` plugin from the anthropics/healthcare repository and is wired up through `${CLAUDE_PLUGIN_ROOT}` in the plugin's `.mcp.json`. Installing the plugin is the install step:

```
/plugin marketplace add anthropics/healthcare
/plugin install healthcare@healthcare
```

No build is involved, because node runs `src/index.mjs` straight from source. The runtime also has zero dependencies and relies on node builtins only, so no packages need fetching before it can start. The server is experimental and pre-release, meant for evaluation against test or sandbox FHIR servers.